An eight-month-old material price and last week's price yield different quotes, because markets for material shift over time. For that reason a material line should never appear without the date of the price behind it, and a volatile price should be called volatile, with a caveat on the quote about its validity. Both requirements are instructions to Claude in the cost buildup reference of `quote-build`, the quoting skill of Anthropic's Claude for Manufacturing plugin.